**Domain claim: the choice it poses and two outcomes that withhold**

A domain claim puts a choice to people with personal accounts: move the account's data into an organization, or start fresh without it. Two responses cause the Claude Compliance API's user preferences endpoint (beta, Claude Enterprise only) to withhold a member's `conversation_preferences` and `cowork_global_instructions` alike. One is choosing to start fresh, and the other is missing the deadline to respond. The claiming organization can be any organization, including one that is not under your parent organization.